Certificate pinning and client certificates do not survive having a request decrypted in transit, and Claude Tag tools that depend on them can fail for that reason. Look at the Bundle's domain entries when this occurs: the host may be named by an allow entry, or it may have a block entry limited to certain methods or paths, which exposes the unblocked remainder to the same treatment. The component doing the decrypting is Agent Proxy. Only Claude Enterprise organizations can use the beta Claude Tag API to review those entries.